Session transcripts do not disappear on their own when an agent finishes working on a GitHub repository: sessions are stateful, so a transcript persists until it is deleted. Zero data retention (ZDR) eligibility is also absent, apart from self-hosted Managed Agents under Legacy ZDR. These terms describe Claude Managed Agents, which is offered in beta on Claude Platform on AWS, on Claude Models on Google Cloud (Anthropic managed) and on the Claude API. The header that identifies this beta is `managed-agents-2026-04-01`.